Wen is adding meeting capture to a language school's Windows app. She assumes it will work the way her audio and chat features did.

It may not. The Zoom plugin's Windows Meeting SDK guide (anthropics/knowledge-work-plugins) warns that feature availability varies by SDK app type, that some features need specific permissions, and that recording requires a special SDK app type. It shows two checks before starting:

```cpp
IMeetingRecordingController* recordingCtrl = meetingService->GetMeetingRecordingController();
if (recordingCtrl) {
    SDKError canRecord = recordingCtrl->CanStartRawRecording();
    if (canRecord == SDKERR_SUCCESS) {
        recordingCtrl->StartRawRecording();
    } else {
        // Not available (wrong app type, insufficient permissions)
    }
}
```

The outer test confirms that the recording controller exists. The inner test calls `StartRawRecording()` only when `CanStartRawRecording()` returns `SDKERR_SUCCESS`. Any other result means recording is unavailable, because of the wrong app type or insufficient permissions.